A 20% to 30% increase in code development velocity is what one company saw with Claude running on Google Cloud's Vertex AI, by its own account. Speed was not the only reported gain: the setup also "enables us to hardwire security into code before it ships." Both claims come from Gunjan Patel, Director of Engineering, Office of the CPO, in a testimonial on Anthropic's Claude on Google Cloud page.